**My Claude Code plugin depends on a package that compiles a native module in `postinstall`. The files show up in `node_modules`, but nothing got built. Why not?**

Claude Code's automatic dependency install is constrained so that no code from the plugin or its packages executes. It passes `--ignore-scripts`, which prevents `preinstall`, `install` and `postinstall` scripts from running. A dependency that builds native modules in those scripts downloads but isn't compiled during this install.

Distributing the plugin through an npm source doesn't change that. Claude Code fetches an npm-source plugin before the dependency install, and none of the package's own install scripts run during the fetch.

For a package that needs its lifecycle scripts to build, install it from a hook into `${CLAUDE_PLUGIN_DATA}`, the plugin's persistent data directory.